**`resources`, `vault_ids` and `budget` work on deployments too**

`resources`, `vault_ids` and `budget` are optional session settings in the Claude Managed Agents beta, and CreateDeployment supports them, along with other optional session config, the same way CreateSession does. `resources` lists items such as a GitHub repository, `vault_ids` supplies vault credentials (MCP auth and environment variables), and `budget` caps list-priced spend with an `amount` in cents, so `"500"` is $5.

```json
{
  "agent": "agent_abc123",
  "environment_id": "env_abc123",
  "vault_ids": ["vlt_abc123"],
  "budget": { "type": "limit", "max_list_cost": { "amount": "500", "currency": "USD" } },
  "schedule": { "type": "cron", "expression": "0 20 * * 5", "timezone": "America/New_York" }
}
```